**Adding a usage impact report to Claude Code**

To get a personal report on what their Claude Code sessions have produced, a user first has to add the plugin that generates it. The command to run combines the plugin's name with the name of Anthropic's `claude-plugins-official` marketplace:

```
/plugin install receipts@claude-plugins-official
```

Running this line installs Receipts, the plugin that turns the user's own session transcripts into an impact report.